Whenever a senior researcher asks what he works on, a first-year student rambles until the person drifts away. He wants an answer that fits in a minute. The Bio-Research plugin (anthropics/knowledge-work-plugins) includes a template in Skill 8, Integration and Synthesis, of its scientific-problem-selection skill. The 1-minute elevator pitch has four lines:

- "I'm working on [problem] because [why it matters]"
- "Current approaches are limited by [gap]"
- "My angle is [approach] which is novel because [what's new]"
- "This will [impact] and I have [advantage]"

The student fills each bracket from his own project, moving from problem to gap to approach to impact. Skill 8 says to practice the pitch until it is natural, passionate and memorable.